**`IncreaseRequests.Get` and `IncreaseRequests.List` (Anthropic Go SDK, beta)**

`client.Beta.Organization.SpendLimits.IncreaseRequests.Get` reads one spend limit increase request by its `spendLimitIncreaseRequestID` string. It calls GET /v1/organizations/spend_limit_increase_requests/{spend_limit_increase_request_id} and returns `*anthropic.BetaSpendLimitIncreaseRequest`. `client.Beta.Organization.SpendLimits.IncreaseRequests.List` takes an `anthropic.BetaOrganizationSpendLimitIncreaseRequestListParams` query, calls GET /v1/organizations/spend_limit_increase_requests, and returns `*pagination.PageCursor[anthropic.BetaSpendLimitIncreaseRequest]`. These two read methods belong to the beta surface of the Anthropic Go SDK.

```go
req, err := client.Beta.Organization.SpendLimits.IncreaseRequests.Get(ctx, spendLimitIncreaseRequestID)

page, err := client.Beta.Organization.SpendLimits.IncreaseRequests.List(ctx,
	anthropic.BetaOrganizationSpendLimitIncreaseRequestListParams{})
```